**We'd rather not operate any workers. Can an agent in Anthropic's own sandbox still query a database that's reachable only through our private MCP server? And if we self-host later, are public MCP servers off the table?**

Yes to the first, no to the second. A Claude Managed Agents (beta) session running in Anthropic's cloud sandboxes can reach private MCP servers through an MCP tunnel, the feature that controls how Anthropic reaches MCP servers in your network. A server in front of a database, or in front of an internal API behind your firewall, is a typical case.

Switching to a self-hosted sandbox later leaves both kinds of server available, since a self-hosted session can use either tunneled or public MCP servers.